A staff scientist at a small biotech company keeps running into ordinary snags with an assay. Nothing threatens the whole program, but the team treats the chosen method as untouchable.

Strategy 1 of Problem Inversion Strategies, a reference in the scientific-problem-selection skill of Anthropic's Bio-Research plugin, addresses this case. Called Unfix Parameters (In Crisis Mode), it is meant for run-of-the-mill issues in project execution. It takes the technique covered in Skill 4 and applies it in a crisis: let a "sacred" fixed parameter float, treating a settled choice as open again.

The scientist lists every fixed parameter in the project and asks three questions of each:

- What if this floated?
- What alternatives exist?
- Which would be easier, faster or more informative?